Calling `new` on the client class was the first thing a developer tried when connecting a PHP bus-timetable chatbot to Claude through the transit agency's Google Cloud project. PHP refused to create the object.

In the Anthropic PHP SDK (`anthropic-ai/sdk`), the client for Google Vertex AI has a private constructor, so application code cannot instantiate it with `new`. It is created with the static method `fromEnvironment()`. The client also needs Google's auth package:

```bash
composer require google/auth
```

With that installed, the chatbot builds its client from two named arguments, `region` and `projectId`:

```php
use Anthropic\Vertex;

$client = Vertex\Client::fromEnvironment(
    region: 'global',
    projectId: 'my-project-id',
);
```

The developer replaces `'my-project-id'` with the ID of the agency's own project. The `use` line imports the `Anthropic\Vertex` namespace, which is why the class is written as `Vertex\Client`.